**The path of an entry into the public claude-code-playground repository**

An entry is one self-contained item, such as a hook example or a demo, in anthropics/claude-code-playground, the GitHub playground of Claude Code setups, skills and demos run by the Anthropic DevRel team.

**Before it is added.** The entry has a `README.md` built on `_template/README.md`. That document explains what the entry shows, includes a demo, tells how it was built (the publicly available model used, the prompts, what did not work), and covers how to run it and its limitations. The entry also goes through the pre-flight checklist, `_template/PREFLIGHT.md`.

**Staging.** The entry sits in a private source repository, which counts as the source of truth.

**Export.** A maintainer does this by hand, in order:

1. starts from a clean, up-to-date checkout of the private `main`;
2. reviews the export's full diff against a checkout of the public repository;
3. commits and pushes the result themselves.

Automation has no part in publishing. An entry is never published by a CI job, bot, webhook or scheduled task, and CI only checks. The public repository's sole automation is the CLA check and Dependabot, whose job is keeping the pinned GitHub Actions current.

**Once public.** The repository is licensed under the Apache License, Version 2.0. An individual entry may include third-party components under their own licenses, and the entry notes them.